# Claude for Teachers: An Overview

Claude for Teachers is an Anthropic product built to help teachers be more effective in the classroom. It is free for verified US K-12 educators. The free offer therefore applies to a teacher who works in K-12, is in the United States, and has been verified.

The product does two kinds of work, one that concerns the students and one that concerns the teacher.

**Planning from class data.** Teachers already keep records about their classes, such as a roster, scores, attendance and their own notes. Claude for Teachers accepts this material and uses it to plan differentiated lessons, meaning lessons in which each group of students gets work suited to that group. The inputs are the records a teacher maintains anyway.

**Coaching from daily lessons.** The second kind of work looks at the teaching itself. Claude for Teachers can analyze how a teacher taught, using each day's lesson as the basis, and coach the teacher on it. This coaching runs on a schedule, and the teacher is the one who sets that schedule.

The two capabilities draw on different material and answer different questions. Class records help Claude plan what each group of students should work on. The day's lesson gives Claude the basis for feedback on the teacher's own practice.